`instructions` is a string that an MCP server sets in one line of config, and it lands directly in Claude's system prompt. It is meant for tool-use hints that don't fit in individual tool descriptions, such as "Always call search_items before get_item — IDs aren't guessable." The server-capabilities reference of the `build-mcp-server` skill (part of the `mcp-server-dev` plugin) calls it "the highest-leverage one-liner in the spec" and tells server authors that if Claude keeps misusing their tools, the fix goes here.